An observatory's log-analysis tool warns operators when a session nears its cap on helper threads. The warning fires too early, and the developer traces it to short-lived threads that appear whenever the main agent seeks guidance from another model.

Those are advisor threads. In Claude Managed Agents (beta), each consultation with the advisor model runs as its own thread and shows up in the session's thread list, but it is exempt from the 25-child-thread limit. The counter should skip it.

Two fields identify such a thread. Its `parent_thread_id` points to the primary thread, and its `agent` value takes the advisor form with the configured model. For an advisor set to Claude Opus 5.6, it is:

```json
{ "type": "advisor", "model": "claude-opus-5-6" }
```

She filters out every thread whose `agent` has the type `advisor` before comparing the count with 25. Advisor models are not available on Amazon Bedrock.